Marta runs IT for a logistics company, and she is tired of entering the same access settings for @Claude in one Slack channel after another. @Claude is the agent that responds when someone tags it in a connected chat surface, backed by remote Claude Code sessions.

What she needs is an identity profile. The `config-guide` skill of the claude-tag-troubleshoot plugin, in the GitHub repository anthropics/claude-tag-plugins, defines an identity profile as "a named, reusable bundle of policy". Profiles exist so that one policy bundle can be defined once and reused across many places. Marta gives the bundle a name, defines its contents a single time, and binds it to each scope that should have it: the organization, a workspace agent scope, or a channel agent scope.